`SubjectKeyIdentifier` and `AuthorityKeyIdentifier` work as a pair on a Claude Enterprise MCP tunnel. The first belongs on your certificate authority (CA) certificate, where it must be present. The second belongs on the server certificate, where it must be present and must match the CA's `SubjectKeyIdentifier`. The `AuthorityKeyIdentifier` rule is a server certificate requirement, so it applies only when you issue the server certificate yourself.